**Letting the user choose which file a command reads**

A review command in Claude Code is more reusable when the file to examine is chosen at invocation. Typing `/review-file src/api/users.ts` can cause Claude to read `src/api/users.ts` first and only then work through the command's prompt. The command file achieves this by writing `Review @$1`, in which `$1` receives the path the user supplied and the symbol before it pulls in that file's contents. The plugin-dev plugin's command-development skill documents this file reference feature as the `@` syntax.